**I'm new to the Claude API and keep running into strings like `managed-agents-2026-04-01` described as "beta headers." What are those actually for?**

A beta header is how you get access to something before it joins the standard Claude API. That covers both experimental features and new model capabilities.

The string you found is a concrete case. `managed-agents-2026-04-01` is the beta header required for self-hosted workers in Claude Managed Agents, which are processes on your own infrastructure that claim sessions and run their tool calls. Those prebuilt workers are in beta on every model, on the Claude API and on Claude Platform on AWS, and the header is what gives access to the feature at this stage.